Imagine a contractor who has been given an application that calls Claude but has not been granted Admin. OpenTelemetry traces are still within reach, because one tracing path asks for no permission at all. The contractor adds the Anthropic SDK to the project and registers a tracer provider in the code. That path is SDK tracing. API tracing stays off limits without Admin, and the same restriction applies to running API tracing and SDK tracing together.